Reading reports, analyzing the site, planning the strategy and keeping the Context current are four uses that a Claude plugin marketplace listing attributes to a single plugin, alongside its writing and editing tasks for briefs and articles. The listing says they happen through the GrowthX connector. The plugin in question is GrowthX for Claude, found at claude.com/marketplace/plugins/growthx.